**I'm new to the Claude Agent SDK email-agent demo. What does a minimal listener file look like, and where do I put the "only from this sender" condition?**

A listener is an event-driven TypeScript file with two exports, `config` and `handler`:

```typescript
import type { ListenerConfig, Email, ListenerContext } from "../types";

export const config: ListenerConfig = {
  id: "unique_id",
  name: "Listener Name",
  enabled: true,
  event: "email_received"
};

export async function handler(email: Email, context: ListenerContext): Promise<void> {
  if (!email.from.includes("example@email.com")) return;

  await context.notify("Notification message", {
    priority: "high"
  });

  await context.starEmail(email.messageId);
  await context.markAsRead(email.messageId);
}
```

The sender condition belongs inside the handler. The `config` names the event type, and the handler decides which emails matter. Here the first line returns for every other sender, and matching emails trigger a high-priority notification, get starred and are marked as read.